Priya handles wholesale accounts for a tea company. A café has phoned to call off a large order, and she wants to handle it from her conversation with Claude. Her worry is that the order might be cancelled before she has checked it is the right one.

The Pipe17 connector for Claude goes beyond reading data: it lets Claude create sales orders, update or cancel orders, and record fulfillments in Pipe17, the order management system its listing describes as the connected OMS for brands and 3PLs. According to the listing, a cancellation starts with a summary of what will change, and Claude asks the user to confirm before going ahead. Priya asks Claude to cancel the café's order, reads the summary, and confirms only if it matches what the café requested.